A robotics lab's administrator, Wen, takes a shared simulation server off the approved hosts on a Saturday. On Monday she finds that one researcher's job is still going there. His laptop had no connection to the server when it picked up the change.

Wen had edited `sshHostAllowlist`, the Claude Desktop setting that lists the hosts allowed for SSH remote sessions. In Claude Desktop 19.28495.1 or later, removing a host can end the sessions running on it, but that depends on the device being connected. If a device isn't connected to the host when it applies the new list, Claude Code on the host goes on as it does through any dropped connection.

To be sure that the work has ended, Wen has to stop its processes on the host itself. Editing the list alone doesn't guarantee it.